Who carries the risk when Claude is used with a Scalable account? The user bears the risks of investing, and Anthropic's terms exclusively govern Claude's responses and actions. Scalable Capital, for its part, neither reviews nor monitors Claude and gives no investment advice. These statements, together with a caution that AI makes mistakes, come from the listing for the Scalable Capital plugin on claude.com.